**Request fails after merging results from two retrievers**

*We combine two backends into one Claude Messages API call. Retriever A emits `search_result` blocks with `"citations": {"enabled": true}`; retriever B omits the field. Each works alone, and together they error. Why?*

Your merged request has mixed citation settings. Citations are off by default, so retriever B's blocks count as disabled while A's are enabled, and the API doesn't allow that. The setting is all-or-nothing per request: either every search result has citations enabled or every one has them disabled.

Normalize the blocks before sending, here in Python:

```python
for block in search_results:
    block["citations"] = {"enabled": True}
```

Cover all `search_result` blocks in the request, whether they sit in user messages or inside tool results. If the web search tool is enabled as well, enabled is the only valid choice.